**`prefix_mismatch_behavior` and the signals to monitor**

`prefix_mismatch_behavior` controls the outcome on Claude Fable 5.2 when a `thinking` block is sent back after the `system` prompt, `tools` or earlier messages changed. With `"error"`, the default, the request gets a 400 error. With `"drop_block"`, which requires the `thinking-binding-controls-2026-08-01` beta header and is a stopgap because it can raise output tokens, the affected blocks are removed and the request continues. After picking a production value, monitor the 400 errors or the `input_transformations` entries.